**How to diagnose a failing request after changing Claude models**

When a Claude API call fails around a model change, work through the model's status and its parameter rules.

**Step 1: Capture the request ID.** This identifier is in the `request-id` response header. From August 19, 2025 onward, error response bodies also contain it directly.

**Step 2: See whether the model was retired.** A retired model answers every request with an error. Claude 2.0, Claude 2.1, and Claude Sonnet 3 reached that state on July 21, 2025.

**Step 3: Look for Claude Sonnet 3.5 IDs.** Search your code for these strings:

```text
claude-3-5-sonnet-20240620
claude-3-5-sonnet-20241022
```

Their deprecation was announced on August 13, 2025, and retirement was scheduled for October 28, 2025. Anthropic advised moving to Claude Sonnet 4.5 (`claude-sonnet-4-5-20250929`) for improved performance and capabilities.

**Step 4: Check sampling parameters if the new model is Claude Opus 4.1.** This model launched on August 5, 2025 as an incremental update to Claude Opus 4, bringing enhanced capabilities and performance improvements. It permits `temperature` or `top_p` in a request, but not the two together. Suppose a shared request builder always sets both fields:

```json
{"temperature": 0.5, "top_p": 0.99}
```

For Claude Opus 4.1, keep only one of them:

```json
{"temperature": 0.5}
```

Keeping `top_p` and dropping `temperature` also satisfies the rule.